Planning a fifth or sixth prompt rewrite for the same Claude model, in hopes of another cost saving, goes past the point where an eval-driven search should have moved on. The wins arrive in the first and second rounds, and later rounds are not where they are expected. These figures reflect representative benchmark evals and are worth re-measuring on the app's own eval. For that reason a cost-reduction search sets a ceiling on prompt rounds: about 3-4 for each model under test.